An error stating that an administrator must grant app permissions appears when someone with a work or school account tries to connect Microsoft 365 to Claude too early. Every attempt fails until the tenant has authorized the integration. The missing step for Claude's Microsoft 365 connector is the one-time admin consent, and the person who gives it is a Microsoft Entra Global Administrator.